**Q: Reading Claude's raw stream for the first time. What's the `index` number, and why does the first text event have no text in it?**

A Claude API response is made of content blocks, such as text or `tool_use` blocks. In the raw Server-Sent Events (SSE) stream, content block events carry an `index` that says which block they belong to. A text block opens empty and later closes with the same index:

```
event: content_block_start
data: {"type":"content_block_start","index":0,"content_block":{"type":"text","text":""}}

event: content_block_stop
data: {"type":"content_block_stop","index":0}
```

The empty `"text":""` is expected. The start event announces the block and its type, and the words arrive between start and stop in `content_block_delta` events that also carry `"index":0`. The stop event holds only its `type` and the `index`.